**Single agent loop kit: what check comes before calling a change done?**

The unit tests. Among the rules for changes in the CLAUDE.md of anthropics/single-agent-loop-kit, the first is that Claude runs this command before it says a change to the kit works:

```
python3 -m unittest discover tests
```

The order matters in that rule: the test run comes first and the claim comes afterward. So if you ask Claude to edit one of the kit's scripts, the file instructs it to run the command above before reporting that the edit works.